**Q: Claude Desktop gateway SSO, `bearerTokenType: "access_token"`. Our authorization server returns `invalid_scope` for `offline_access`, but I never put that in `scopes`. Where's it coming from?**

Claude Desktop adds it. With `bearerTokenType: "access_token"`, the app automatically appends `offline_access` to whatever `scopes` value you supply, because silent token refresh depends on that scope. The append happens unless `appendOfflineAccess` is set to `false`.

Since your server rejects the scope with `invalid_scope`, make two changes. Set `appendOfflineAccess` to `false`, and list your provider's own refresh-token scope in `scopes`.

This fix is for authorization servers that reject `offline_access`. For Microsoft Entra ID, Okta, and Auth0, keep the automatic append on.